Nadia, a property manager who codes on weekends, has a Zoom Team Chat bot running on her laptop. She wants Zoom to deliver real events to it while she is still developing, without deploying anything.

For local development, the Team Chat webhook guide in the partner-built Zoom plugin, part of Anthropic's knowledge-work-plugins repository, uses ngrok to expose the local server at an HTTPS URL. She installs it with npm, points it at port 4000, and copies the resulting HTTPS URL, with the `/webhook` path, into Zoom Marketplace as the Bot Endpoint URL, the address where Zoom posts its webhooks.

```bash
# Install ngrok
npm install -g ngrok

# Expose local server
ngrok http 4000

# Copy HTTPS URL to Zoom Marketplace
# Example: https://abc123.ngrok.io/webhook
```

Once she saves the URL, Zoom sends a validation request to verify the endpoint.